ActiveTax Technology® is 55ip's technology, named in the J.P. Morgan Asset Management (55ip) listing in the Claude marketplace. According to that listing, it enables advisors to do two things: generate personalized Tax Transition Proposals, which illustrate scenarios for moving a client portfolio to a new investment strategy, and compare different realized capital-gain scenarios. The work is based on the client's investment and tax-budget preferences. Only existing 55ip clients can use the connector.